**Q: I'm writing an MCP client. When the server sends several input requests at once, do I generate my own IDs for the answers or return them in order?**

Neither. Under MCP proposal SEP-2322 (created 2026-02-03), the server assigns the keys of the `inputRequests` map when it issues its requests, and your client sends each response in `inputResponses` under the corresponding key. If the server asks an elicitation question under `"github_login"` and a sampling question under `"capital_of_france"`, your `inputResponses` map uses those same two keys, each holding the matching result. The shared key is what links a response to its request. SEP-2322 is Final and kept as a historical record, so confirm requirements against the current MCP specification.